**The six endpoints of the Access Transparency transparency log**

Access Transparency, available to eligible customers, includes a beta transparency log: a Merkle tree whose leaves are an organization's Access Transparency events. The Compliance API exposes it through six read-only endpoints that share the prefix `https://api.anthropic.com/v1/compliance/transparency_log/`.

| Endpoint | What comes back |
| --- | --- |
| `GET /checkpoint` | The newest signed checkpoint |
| `GET /keys` | The set of verifier keys |
| `GET /inclusion` | An inclusion proof for a single event |
| `GET /consistency` | A consistency proof from a checkpoint you hold to the newest one |
| `GET /tile/{level}/{index}` | A tile of Merkle hashes |
| `GET /tile/entries/{index}` | An entry bundle containing leaf bytes |

A checkpoint is a signed statement of the log's origin, size and root hash, and a fresh one is published each time the log grows. An inclusion proof shows that an event sits at its position under a checkpoint. A consistency proof shows that a later checkpoint only extends an earlier one.

Checkpoints, tiles and entry bundles match the wire format of C2SP tlog-tiles, an open specification, exactly. That makes `/inclusion` and `/consistency` conveniences. A client can compute any proof from tiles, so it never needs to trust what those two endpoints return, and it checks their hashes against a signed checkpoint.

Inclusion proofs depend on checkpoint publication. For an event that was just served, the proof exists once a checkpoint covers the event's position, which normally happens very shortly after the event appears. An earlier request gets `404`, and the client waits briefly and tries again.

Because every endpoint is read-only, a customer cannot amend or delete an entry. The log has no expiry either, unlike Access Transparency events on the Activity Feed, which follow the feed's 6-year retention.